**`/memories` on first use**

`/memories` is the root directory of the Claude API memory tool, and viewing it while the store is still empty is a valid operation. A handler should not report it as an error. `BetaLocalFilesystemMemoryTool`, the ready-made local-filesystem implementation in the Python and TypeScript SDKs, shows the expected handling. It creates the memory root before Claude's first call. Its reply to that first `view` is the usual list header plus one size-and-path line describing the empty directory.